"We never wrote any organization policies, so nothing can be blocking outsiders," says the only engineer at a crossword-generator company that wants its Claude safety data in its own S3 bucket. How the AWS account was opened matters, though.

An account created with **Sign up for AWS (new)** belongs to an AWS organization whose policies AWS manages. One is a resource control policy (RCP) named `ManagedAccountResourceControlPolicy`, containing the statement `DenyAnyoneOutsideMyOrgAndAWS`. Customer-owned storage in Enterprise Frontier Safeguards (EFS, in beta) depends on Anthropic assuming your IAM roles from account `804820989669`, and this RCP makes AWS refuse. An exception for Anthropic's account is therefore required, or **Test setup** fails at the IAM roles. Before attempting to change the policy, read "Managed policies for your organization" in AWS's documentation.